**Q: Before I build request logging into every app just to see who burns the most Claude tokens: does Anthropic already expose that?**

Yes, through the Usage and Cost Analytics API, currently in beta. It reports your organization's historical token usage and cost, and it handles three kinds of question:

- **Attribution:** break results down by workspace, API key, model, service tier, or the user or service account behind each request.
- **Ranking:** order results by tokens, requests or cost, to learn, for example, which API keys spend the most this month.
- **Trends:** split results into daily, hourly or per-minute buckets for dashboards and finance reports.

For a Claude Console organization, the data is similar to what the Console's Usage and Cost pages display.